One slow custom tool (a tool that your own code executes) can leave every later event of a Claude Managed Agents (beta) session unread for as long as it runs, and a slow approval has the same effect. This happens in a Rust client whose stream loop does the work itself before fetching the next event. In the arm below, `run` executes the tool and sends its result. The cause is inline handling, which limits the loop to one call at a time.

```rust
Some(Permission::Allow) => {
    run(&call.id, &call.name, &call.input).await?;
}
```